**Running code at key moments of an agent's run**

Developers often want their own code to run when a prompt arrives, just before a tool executes, or after it finishes. With the raw Messages API, catching those moments means manual interception. The Claude Agent SDK for Python fires callbacks at such lifecycle events automatically and calls them hooks. The three that match those moments are `UserPromptSubmit`, `PreToolUse` and `PostToolUse`, in that order.